Renaming one field in a ski resort's lift-ticket system touches both the web client and the server, which live in different GitHub projects. The team's workaround has been two agent runs, with a human copying notes from one to the other.

One Claude Managed Agents session can hold several GitHub repositories at once. A session is a single run of an agent, and each repository is a session resource with its own URL, mount path and authorization token. In the Java SDK (beta classes), the pair looks like this:

```java
var resources = List.of(
    SessionCreateParams.Resource.ofGitHubRepository(BetaManagedAgentsGitHubRepositoryResourceParams.builder()
        .url("https://github.com/org/frontend")
        .mountPath("/workspace/frontend")
        .authorizationToken("ghp_your_github_token")
        .build()),
    SessionCreateParams.Resource.ofGitHubRepository(BetaManagedAgentsGitHubRepositoryResourceParams.builder()
        .url("https://github.com/org/backend")
        .mountPath("/workspace/backend")
        .authorizationToken("ghp_your_github_token")
        .build()));
```

`org/frontend` is mounted at `/workspace/frontend` and `org/backend` at `/workspace/backend`, so both halves of the rename belong to the same session. The token is set on each entry, even when the value is the same.